**How would an agent follow money from one account through several hops, using only MongoDB?**

With `$graphLookup`, MongoDB's graph traversal stage. The Python builder `build_graph_pipeline` in the MongoDB Atlas cookbook for Claude Managed Agents returns:

```python
[
    {"$match": {"sender.account_number": account_id}},
    {
        "$graphLookup": {
            "from": collection,
            "startWith": "$recipient.account_number",
            "connectFromField": "recipient.account_number",
            "connectToField": "sender.account_number",
            "as": "chain",
            "maxDepth": max_depth,
            "depthField": "depth",
        }
    },
]
```

The `$match` stage selects transactions sent by the account. The lookup starts from their recipients and keeps linking each recipient to transactions where that account is the sender. What it finds goes into `chain`, with `depth` as the depth field. `max_depth` defaults to 4 and `collection` defaults to `"transactions"`.